**Nightfall AI integration with the Claude Compliance API**

Nightfall AI integrates with the Claude Compliance API, Anthropic's API for monitoring Claude activity, to detect sensitive data in Claude Enterprise chats and file uploads. The categories it detects are PII (personally identifiable information), PHI (protected health information), PCI (payment card data), secrets, and source code. The integration is monitor-only. It provides admin alerts, end-user notifications, and an audit trail, in the same workflow as other SaaS connectors.